A benefits coordinator at a design agency with staff in Denver, Seattle and Brooklyn is asked why the time-off and new-parent rules can't simply be the same for everyone. The `policy-drafting` skill in the employment-legal plugin of Anthropic's claude-for-legal repository lists both topics among those with jurisdictional variance, each for its own reason. According to the skill, paid leave varies because state mandates, in California, New York, Colorado, Washington and others, come with different accrual rates, uses and carryover. Parental leave varies because state programs, such as CA PFL and NY PFL, layer on top of FMLA. When Claude drafts either policy with this skill, it checks each state in the company's footprint for a specific rule and writes a state supplement wherever the rule differs from the core policy.